**Where a published MCP server declares its version**

To state which release of a Model Context Protocol (MCP) server is being published, the author writes a string such as `1.0.0` into the server's metadata file, `server.json`. The MCP Registry (in preview) makes this a MUST-level requirement. The string belongs at the top level of the file, next to the schema URL, name, title, description and package list, under the key `version`. The excerpt below leaves out the `packages` array:

```json
{
  "$schema": "https://static.modelcontextprotocol.io/schemas/2025-12-11/server.schema.json",
  "name": "io.github.username/email-integration-mcp",
  "title": "Email Integration",
  "description": "Send emails and manage email accounts",
  "version": "1.0.0"
}
```